**Q: Can I have more than one storage location for Zoom Video SDK recordings? And why won't it let me remove the one I have now?**

You can add several. Zoom Video SDK BYOS (Bring Your Own Storage), which saves cloud recordings directly to Amazon S3, allows multiple storage locations, but only one of them is the default. To make a different location the default, use the ellipsis menu.

If the location you are trying to remove is your only one, that explains the refusal: the only storage location cannot be deleted, so add another first. Before deleting, note the warning in the BYOS guide of the Zoom plugin for Claude that deleting a storage location permanently removes the metadata, while the S3 files are unaffected.